**Proceed, fix first, or stop: how the classification memo opens**

A reader of the memo reaches the verdict early, since the first part, Bottom line, says whether the proposed engagement can proceed, needs something fixed first, or should stop, and gives the reason in one sentence. Classification, Test results, Gap analysis, Escalation and Next steps come after it. Above all of this are a role-dependent work-product header and fields for the proposed arrangement, jurisdiction, purposes and tests applied. The document is titled "Worker Classification Analysis" and is produced by the worker-classification skill in Anthropic's claude-for-legal repository.